A teammate who is a test user on one of your Linked billing apps tries to link an organization to a second app that isn't live, and the approval page refuses. The cause is that every app in the Claude Platform OAuth beta has its own **Test users** list, and the teammate is missing from the second one. Switching **Who can link** away from **Test users only** isn't possible before the app is live. Should the teammate go back to that app, it gets `access_denied`.